`runner.params[:messages].last` holds the tool results that the beta tool runner in the Claude Ruby SDK has just added on its own, once `runner.next_message` has returned from a turn with tool calls. The Ruby runner has no hook that hands those results back, so this entry is the place to change them. Any edit has to happen before the next request, which is what sends the results to Claude.

```ruby
message = runner.next_message
tool_results_message = runner.params[:messages].last
# Modify tool_results_message here, before the next request
```